A member of an astronomy club mentions that the club's stargazing planner gave a strange answer three weeks ago. The volunteer developer keeps only the last five days of activity and has nothing to inspect. Before extending that, she wants to know where logging for Claude in Microsoft Foundry is set up and what switching it on changes.

Anthropic recommends logging activity on at least a 30-day rolling basis, to understand usage patterns and investigate potential issues. A window of that length would have covered this report.

Azure's logging services are configured within the club's own Azure subscription. Enabling them does not give Microsoft or Anthropic access to content beyond what is necessary for billing and service operation. With logs in place, Azure Log Analytics is the tool for querying and analyzing requests and responses.